One first try plus up to two more: that is the default allowance when a Claude API request from the Anthropic C# SDK hits an error that the SDK treats as retryable. Connection errors and 5xx server errors are examples of that kind. An application that wants a different number of retries configures it when creating the `AnthropicClient`, through the `MaxRetries` property:

```csharp
using Anthropic;

// Three retries instead of the default two
AnthropicClient client = new() { MaxRetries = 3 };
```